Priyanka approved a public-looking domain for her agent, then worried that the name might point at an internal machine or a cloud metadata address. srt-proxy, the standalone proxy of Anthropic's Sandbox Runtime, checks for this after its decider, the process that approves requests, has allowed one. Before dialling an allowed hostname, it resolves the name once and drops loopback, link-local and metadata addresses, the machine's own addresses, and the private ranges `10/8`, `172.16/12`, `192.168/16`, `100.64/10` and `fc00::/7`. It then dials the address that passed the check. If only forbidden addresses result, the client gets 403 `address_not_allowed`. One condition matters: with `--parent-proxy`, srt-proxy hands the name to the parent without resolving it, so that check becomes the parent proxy's job.